# Matching Exercise: Which Platform Takes Which Claude Opus 4.5 ID?

Claude Opus 4.5 is named by four different strings, depending on the platform that serves it. Match each string to its platforms before reading the answers.

```
A. claude-opus-4-5
B. claude-opus-4-5-20251101
C. claude-opus-4-5@20251101
D. global.anthropic.claude-opus-4-5-20251101-v1:0
```

Platforms: Claude API, Amazon Bedrock, Claude Platform on AWS, Microsoft Foundry, Claude Models on Google Cloud (Google managed), and Claude Models on Google Cloud (Anthropic managed).

**String A** has three uses. It is the alias for the model on the Claude API, and it is the model ID on both Microsoft Foundry and Claude Platform on AWS.

**String B** has two. It is the model ID on the Claude API, and the Anthropic-managed offering on Google Cloud uses it unchanged.

**String C** belongs only to the Google-managed offering on Google Cloud. An `@` stands where string B has a hyphen before `20251101`.

**String D** belongs only to Amazon Bedrock. It is a Bedrock-style ID used on the `bedrock-runtime` endpoint, the home of the InvokeModel and Converse APIs for this model.

Two pairs are easy to confuse. Knowing that a deployment is "on Google Cloud" does not settle the ID, because the Google-managed and Anthropic-managed offerings take C and B respectively. Amazon Bedrock and Claude Platform on AWS are likewise separate entries: the first takes the long form D, and the second takes the short form A.